**Continuing a conversation after a safety stop**

Once Claude Opus 5.6 learns that a classifier stopped its response, it might tell the user that the refusal was wrong, which can make the user doubt the refusal. Such remarks drop when the model is told that a safety classifier, not a tool or API error, stopped it; that the remainder was withheld and unfinished tool calls never ran; that it mustn't produce the content again, even reworded; that it should assume the stop was right; and that it should tell the person an automated safety check stopped the response, without guessing why. This refusal note goes in a `user` message following the stopped response.